A developer at an online tutoring company wants students to join lessons from inside the company's own website. Her first idea is to put the Zoom credentials in the page's JavaScript and let the browser prove who is allowed in.

The Zoom plugin in Anthropic's knowledge-work-plugins GitHub repository (`partner-built/zoom-plugin`) includes a Meeting SDK authorization reference that advises against this. It explains that the Zoom Meeting SDK authenticates users joining meetings with JWT (JSON Web Token) signatures. Each signature is made with the SDK Secret, and the reference says signatures must be generated server-side to protect that secret.

For the tutoring site, the signing code therefore belongs on the company's server. The server builds the token and signs it with the SDK Secret, which never appears in client code.